**New to this. What does "single-player AI" mean in the Claude Academy course about human-agent teams?**

It describes the way most people use AI. In "Building Effective Human Agent Teams (Beta)" on Claude Academy, single-player mode means that you ask AI to help you complete tasks, and the AI acts as a trusty assistant. If that matches how you work with AI, you are in single-player mode along with most other users. The course uses the term as its starting point and contrasts it with multiplayer AI, which many teams are moving toward as agents grow more capable and which looks like building a human-agent team.